**Q: When I ask Claude Code to "use a workflow," what is actually running my task? Is Claude just delegating step by step like it does with subagents?**

A: It works differently from turn-by-turn delegation. In a dynamic workflow, Claude writes a complete JavaScript orchestration script for your task and passes it to the Workflow tool. The Claude Code runtime then executes that script in the background. The script decides which subagents to spawn, in parallel or in stages, and holds their results in variables. With ordinary subagents, Claude keeps the plan in its own context and chooses what to delegate each turn. Dynamic workflows require Claude Code v2.1.154 or later, and Python Agent SDK 0.2.90 and later bundle a compatible CLI. From the SDK, add `Workflow` to `allowed_tools` and ask for a workflow in plain words.